The Claude API's beta Add RBAC Group Member endpoint takes two IDs, both strings. `rbac_group_id` is a path parameter that holds the ID of the RBAC Group. `user_id` is a body parameter that holds the ID of the User to add.

```
POST /v1/organizations/rbac_groups/{rbac_group_id}/members
```

```json
{
  "user_id": "user_01WxYzAbCdEfGhJkMnPqRsTu"
}
```

The endpoint serves Claude Enterprise organizations only, and it cannot modify groups with source type `"scim"`, which are provisioned by an identity provider.